**`unsupported_charset` on validate_archive: what status does it come with?**

HTTP 400. Validate Plugin Marketplace Archive (`POST /v1/organizations/plugin_marketplaces/validate_archive`), in the Plugins API for Claude Enterprise organizations, pairs `unsupported_charset` with status 400 and puts the code in `error.details.error_code` of the response body. Check that field rather than the status alone, because this endpoint answers 400 in other situations too: an `archive` part sent without a filename, a second archive part, or any form field other than `archive`. Claude Platform (Claude Console) organizations and organizations with HIPAA readiness enabled don't have access to this API.